Data scientists at a fisheries forecasting company complain that Claude Code's notebook changes get thrown out more often than its ordinary file edits. The tooling developer wants a number for each kind of change before taking sides.

Records from the Claude Code Analytics API include `tool_actions`, with `accepted` and `rejected` proposal counts for `edit_tool`, `multi_edit_tool`, `write_tool`, and `notebook_edit_tool`. The acceptance rate is `accepted / (accepted + rejected)`, computed separately for each tool type. An edit tool with 45 accepted and 5 rejected gives 45 / 50, or 90 percent. In Python:

```python
for tool, counts in record["tool_actions"].items():
    total = counts["accepted"] + counts["rejected"]
    if total:
        print(tool, counts["accepted"] / total)
```

Because an actor can have several records for one day, add the counts across records first, then compare `notebook_edit_tool` with `edit_tool`.